# How to pick up pull request work in the Claude Code CLI after exiting

Claude Code writes each session, a saved conversation tied to a project directory, to a local transcript file as you go. Exiting doesn't lose it, and neither does `/clear`. These steps assume the session is no longer running, so Claude Code loads it from that transcript.

1. **Find the session.** Pass the pull request number to `--from-pr`:

   ```bash
   claude --from-pr 88
   ```

   The session picker appears, showing the sessions linked to pull request 88.

2. **Or resume directly to get your permission mode back.** From a terminal and without `-p`, these forms restore the mode the session was in, apart from certain exception cases:

   ```bash
   claude --continue
   claude --resume <session-id>
   claude --resume <name>
   ```

   The name form qualifies only when the name matches one session. Selecting from the picker follows separate permission rules. If you want a different mode, `--permission-mode` or `--dangerously-skip-permissions` overrides the restored one.

3. **Check the model and goal.** With `claude --resume` or `--continue`, the session stays on the model it had been using, again with certain exceptions. A goal that was still active at the end of the session remains in place.

4. **Look for unfinished work.** Read the transcript for notes about background subagents, background Bash commands, or workflows that ended along with the earlier process. Each is marked as not having finished.

5. **Restart what you still need.** Scheduled tasks scoped to the session return, with some exceptions. Background Bash tasks and monitor tasks don't.